**`client.beta.environments.work.poll`** is a beta method of the Anthropic TypeScript SDK that polls an environment for work. It takes the environment ID and a parameters object, and it calls GET /v1/environments/{environment_id}/work/poll. The return type is `BetaSelfHostedWork | null`, so the result can be null and calling code has to allow for that case.

```ts
client.beta.environments.work.poll(environmentID, { ...params })
// GET /v1/environments/{environment_id}/work/poll -> BetaSelfHostedWork | null
```